Features Overview, reachable at `https://platform.claude.com/docs/en/build-with-claude/overview.md`, is a catalog of Claude Platform features. Each feature on the list comes with its purpose and with where it is available. It is separate from the Models Overview page, which deals with model IDs, context windows, pricing and comparative latency for Claude models.